An `ant` command in a second terminal can unexpectedly run with organization-wide admin rights on Claude Platform after you sign in for admin work elsewhere. This lasts until the previous profile is restored. Separately, the sign-in shell keeps sending its exported `ANTHROPIC_AUTH_TOKEN` on each SDK and CLI call, provided `ANTHROPIC_API_KEY` is unset, and changing the active profile does not stop that. A dedicated administration shell and cleanup afterward address both effects. The cross-shell behavior comes from `ant auth login --profile admin --admin`, which makes `admin` the active profile.